Media sending in the Zoom plugin's Windows Meeting SDK examples runs on its own detached thread, and it stops when a `running_` flag turns false or when the stored sender pointer becomes null. For the virtual microphone, the thread is launched in `onMicStartSend` and the flag is cleared in `onMicStopSend`. The virtual camera does the same work in `onStartSend` and `onStopSend`.

```cpp
void onMicStartSend() override {
    std::thread([this]() { PlayAudio(); }).detach();
}

void onMicStopSend() override {
    running_ = false;
}
```